**Decision guide: choosing date settings for a TRES Finance ledger link**

Links to the Transactions tab of the TRES Finance ledger control time with `fromDate`, `toDate` and `dateType`. The tres-ledger-link skill, from the TRES Finance plugin for Claude Code, gives rules that depend on what the user wants to see.

**The user names a specific period.** Set both dates and pair them with `dateType=Custom%20date`; omitting `dateType` is also permitted. Pairing dates with `Last%2030%20days` or `All%20time` breaks the skill's rules. Its example for failed transactions missing fiat in Q1 2026 adds two boolean filters to such a range:

```
https://<subdomain>.tres.finance/ledger?fromDate=2026-01-01&toDate=2026-03-31&dateType=Custom%20date&failedTransactions=true&missingFiat=true
```

**The user wants all history.** Use `dateType=All%20time` and include no dates. The example for two specific wallets lists their numeric IDs in `internalAccounts`, the parameter for org-owned wallets, joined by a comma:

```
https://<subdomain>.tres.finance/ledger?dateType=All%20time&internalAccounts=12345,67890
```

**The user gives a transaction hash and a date.** Once `transactionHash` is set, the dashboard ignores any date filter. Claude is told to warn the user about this whenever their request also contains a date.

**The user just created a transaction and wants it pinned.** Set `transactionHash` together with `dateType=All%20time`. The skill prescribes this combination so that a pending or backdated row shows immediately.